**The no-form prerequisite for connector sign-up**

The no-form prerequisite is one of the conditions for sign-up with Claude from a connector, which is part of the signing in with Claude beta. It says that Claude must not show the person any form before the connector connects. Two examples of disqualifying forms are a region picker and a field where the person enters a server URL. Those two are illustrations, and the rule covers any form displayed in Claude at that stage.